**Q: Can unacknowledged claims be picked up again in a self-hosted Managed Agents queue? I'd want that after about two minutes, and I'm in Go.**

Yes. The work poller that `environments.NewWorkPoller()` creates has a `ReclaimOlderThanMs` option. It reclaims work items that were claimed but never acknowledged within the window you set. The unit is milliseconds, so two minutes is 120000, and a value of 120 would mean only 120 milliseconds.

The condition has two parts: the item was claimed, and it was not acknowledged within the window. Python's `work.poller()` spells the option `reclaim_older_than_ms`, and TypeScript's `new WorkPoller()` spells it `reclaimOlderThanMs`. Claude Managed Agents is in beta on the Claude API and Claude Platform on AWS.